**Does the host list also fence in web page fetching?**

Noor, a security analyst at a publishing house, listed four approved hosts for her company's coding sessions. She is about to report that Claude can now fetch web pages only from those four.

That report would go too far. In Claude Desktop Code sessions, the `allowedEgressHosts` key does two things. It produces the network sandbox, which restricts shell commands to the listed hosts where the sandbox is running. It also produces allow rules for Claude's `WebFetch` tool for those same hosts, except for entries that open a host to Web Fetch alone.

The `WebFetch` rules are allow rules, and they don't block other hosts. Noor can write that sandboxed shell commands are limited to the four hosts, but she can't cite these rules as a block on fetching from a fifth.